The Adspirer Retail Media Ads plugin, a retail media agent for Amazon Ads and Walmart Connect on the Claude marketplace, provides eight tools. Its listing names them in this order:

- `activate_ad_accounts`
- `amazon_ads_read`
- `amazon_ads_write`
- `get_connections_status`
- `get_tool_schema`
- `get_usage_status`
- `walmart_ads_read`
- `walmart_ads_write`

The names include one read tool and one write tool for each of the two advertising platforms.